**Q: Before I drop down to raw Guzzle for a path the SDK doesn't wrap: will I lose auth and retry handling, or is there a better way?**

There is a better way inside the Anthropic PHP SDK. The `$client->request` method sends a request to an undocumented endpoint through your existing client, so authentication, retries and the other client features still apply. You describe the request with named arguments:

```php
$client = new Client();

$response = $client->request(
    method: 'post',
    path: '/undocumented/endpoint',
    query: ['dog' => 'woof'],
    headers: ['useful-header' => 'interesting-value'],
    body: ['hello' => 'world']
);
```

`method` is the HTTP verb and `path` is the endpoint. The `query`, `headers` and `body` arguments each take an array here. Replace the placeholder values with the ones your endpoint expects.